**We're winding down our organization. I was going to delete the users first and then turn off the Claude Desktop account block. Any problem with that?**

Reverse the order. A removed user's device can't get the change, because Claude Desktop picks it up only when someone uses the app there while signed in to your organization.

Start in the Enterprise Admin Console at **Organization settings > Desktop 3P > Connection**. Under **Desktop sign-in**, turn off the **Block other accounts after a member signs in** switch, which removes the block on personal accounts and other organizations' accounts for every device. Wait until the users' devices have received that change, and only then remove the users from your organization.